# The reach of the Claude Tag Bundle endpoints

Five operations make up the Bundle endpoints of the Claude Tag API: list, get, update, attach and detach. The API is in beta under the header `experimental-claude-tag-2026-10-21`, and only Claude Enterprise organizations can use it. A Bundle is a named set of access, such as connectors, repositories, plugins, credentials and domains, which Claude uses in the Slack channels and workspaces where it is attached.

These operations work within attachment rules, text rules and a category of Bundles that the API can't change. Changing a Bundle records events in the Claude Tag Activity Feed.

| Task | Through the API? |
|---|---|
| List Bundles or get one by its `capp_` ID | Yes |
| Update, attach or detach a Bundle | Yes, within the rules |
| Read the secret of a credential in a Bundle | No |
| Edit the contents of a Bundle that the API can't change | No, use claude.ai |
| Attach or detach the Bundle of an on-call setup | No |
| Change attachments where an on-call setup manages the channel or workspace | No |

The secrets row has no exception: there is no endpoint that hands back a credential's secret, although credentials are among the parts of a Bundle that the API can change.

The on-call restriction applies in two directions. One concerns the Bundle, which can't be attached or detached if it belongs to an on-call setup. The other concerns the place, because a channel or workspace under that setup's management is closed to attachment changes from the API.

Where a Bundle is one that the API can't change, its contents are edited in claude.ai and nowhere else.